Every quarter, Omar's script walks a spreadsheet of workspaces and resets a deployment bot's role in each one. This run, three rows came back with HTTP 400 while the rest succeeded with an identical body. All three belong to marketing campaigns that ended last year and whose workspaces were archived.

The archiving explains it. Omar's script uses the Claude API's Update Service Account Workspace Member endpoint, which belongs to the beta organization API and changes a service account's role in a workspace:

```
POST /v1/organizations/workspaces/{workspace_id}/service_accounts/{service_account_id}
```

When `workspace_id` points to an archived workspace, the endpoint returns 400. A valid `workspace_role` and a proper `org:admin` OAuth access token do not change that result. Omar's fix is to drop archived workspaces from the spreadsheet so that the script sends updates only for the others.